**Support reply: "I added a model and can't put a budget on its sessions"**

Thanks for the details about your self-hosted Claude Managed Agents server. You added `acme-sonnet` to the model catalog, and a session that uses it can't take a budget. The cause is a missing price. A session can't be given a budget if any of its models has no price, and an added or mapped ID needs its own price when it doesn't start with a known model's ID.

You also looked for a `CMA_` variable for this. There isn't one: `pricing.models`, `models.settings` and `compaction.triggers` are file-only settings, all keyed by model ID. This version of your YAML settings file has both pieces:

```yaml
models:
  settings:
    acme-sonnet:
      fast_supported: false
      max_tokens: 32000
pricing:
  models:
    acme-sonnet:
      input: "3"
      output: "15"
```

The prices are US dollars per million tokens, in quotes.

Two notes on the model entry. First, `fast_supported` states whether the model accepts `speed: "fast"`, and it's required for a model that you add. Second, `max_tokens` is sent on each model call, defaults to `64000` for an added model, and can't exceed the model's output limit, so replace `32000` with a figure that suits your model. The requirement and the `64000` default both have one exception: an ID made of a known model's ID, a hyphen and more text.

The same `models.settings` key also edits models that the built-in catalog already contains. For those, write only the fields that should differ, and the others retain their built-in values.